**Trajectory Labs result for auto mode and Codex Auto-review**

Trajectory Labs' prompt injection evaluation, which Anthropic commissioned, found that none of its 720 attack attempts succeeded against Claude Fable 5, Opus 5, or Sonnet 5 running Claude Code's auto mode, the mode where a classifier reviews each tool call. GPT-5.6 Sol running in the Auto-review permission mode of Codex v0.144.5 had an attack success rate of 5.83%. The products were tested in their latest publicly available versions as of July 17, 2026.